On concert on-sale days, messages to an event-ticketing site sit in a shared inbox until a coordinator gets around to sorting them. The developer is replacing that manual step with Claude and wants to show what the wait was costing.

Time-to-assignment is the metric to track. It measures how quickly a support ticket is assigned after the customer submits it. It matters because faster assignment generally leads to quicker resolutions and better customer satisfaction.

For a benchmark, best-in-class systems often average under 5 minutes. Many aim for near-instantaneous routing, which is possible when a large language model such as Claude does the work. The developer can log each ticket's submission time and assignment time, average the gap, and compare the coordinator's inbox with the Claude-based router, since the metric can apply with or without a language model.